Each morning, an online school's file indexer reports the same dozen items as "pending retry", and the list never shrinks. The indexer fetches resources by ID from Claude Platform's Compliance API and puts every failure back in line, including 404 Not Found. For this status, retrying is usually pointless. When the 404 message names a resource, it usually means that the resource was deleted or never existed, so the indexer should remove the ID from its queue and move on. "Usually" matters here, because some Compliance API 404s mean something else, and Anthropic lists those exceptions under "404s that mean something else". The developer should check them before discarding every 404, and can log the `request-id` header of each dropped item in case one needs escalating to support.